`user` is one of two `role` values in a Compliance API remote session transcript (Claude Enterprise only), and it does not prove human authorship. In Claude Tag, most messages from other Claude sessions and other bots' Slack posts come back under this role with a `delivery` object stating how each arrived and, where recorded, who sent it. A `user` message lacking `delivery` can still be an app's post made through a person's Slack account, or Claude's answer from that person's own session.